**Q: Total newcomer here. A friend keeps mentioning "Claude." What is it, who makes it, and is it only for office stuff?**

Claude is an AI assistant made by the company Anthropic. You use it by chatting: you type what you want, and Claude responds. It is meant to help you do your best work, and it can act as a collaborator that supports you on the things you care about.

It isn't limited to the office. At work, you might bring Claude a project whose scope keeps growing or an inbox you need to get through. At home, you might bring it a cross-country move or the question of what's for dinner. Both large and small tasks are reasonable things to hand to Claude.